**Q: If our plant sets the Claude for Manufacturing reports to summary-first, we still get the complete NCR underneath, don't we?**

Yes. The `ncr-writeup` skill takes its report depth from the **Report depth** line of the `## Plant context` block. That line is either `summary-first` or `full`, and when it is absent the skill treats it as `full`.

With `summary-first`, a short summary sits above the full document and covers what was found, what it affects and what happens next. The setting moves nothing out and drops nothing, so every required field of the nonconformance report (NCR) is still present in the document below the summary.